**Python SDK: how do I make Claude always reply in French?**

Put the language instruction in the `system` parameter of `client.messages.create`. That parameter holds the system prompt, which is the most reliable place to set the response language because it stays stable on every turn.

```python
import anthropic

client = anthropic.Anthropic()

message = client.messages.create(
    model="claude-opus-5-6",
    max_tokens=1024,
    system="Always respond in French, regardless of the language the user writes in.",
    messages=[{"role": "user", "content": "How do I reset my password?"}],
)

print(message.content)
```

The user's question here is in English, and the system prompt tells Claude Opus 5.6 to answer in French anyway. To target a different language, change the language name in the `system` string.